With a test set of past questions already scoring answer quality, the developer of a gardening-advice bot on the Claude API has been trying speed-ups one evening at a time. The candidates have piled up, and she needs them ranked against one another.

For many changes weighed against each other on an eval (the project's check of answer quality), the claude-api skill has a dedicated reference: `shared/latency-optimization/search.md`. It belongs to the `latency-optimize` workflow, and Claude reads it when that kind of comparison is needed. She starts with `/claude-api latency-optimize`, followed by her request and a budget.

The budget she names covers every billed run inside it and nothing beyond it. If she leaves the search unattended, the application's files stay as they were: Claude makes and times each change in a temporary copy of the project and brings every change back as a patch file.